Drive-through customers won't wait, so a burger chain's ordering assistant pays extra for quicker replies from Claude Opus 5. The same team also runs a menu-planning agent in Claude Managed Agents with a copied speed setting. Both are moving to Claude Fable 5.2.

The setting is fast mode, `speed: "fast"`. In Messages API requests on the Claude API, it should stay only when fast mode is available for the target model, and Claude Fable 5.2 supports it. The ordering assistant keeps it and re-baselines cost: fast mode on Claude Fable 5.2 is $16 USD per million input tokens and $80 USD per million output tokens, against $10 USD and $50 USD on Claude Opus 5.

The `fast-mode-2026-02-01` beta header is no longer needed, though requests that send it keep working. The menu-planning agent is handled differently: in Claude Managed Agents, `speed: "fast"` gets removed.